**Which header identifies a specific call?**

*I'm new to all this. I'm trying Claude from the OpenAI SDK and would like each log line to include whatever ID Anthropic assigns to the request. Where does that live?*

Look in the `x-request-id` response header. Anthropic's OpenAI SDK compatibility layer, the feature that lets an OpenAI SDK send requests to the Claude API, fully supports it, and the value it carries is the Claude API request ID. It takes the place of the `request-id` header, so logging code for this layer should use the name with the `x-` prefix:

```python
# headers: the HTTP response headers (Python)
request_id = headers.get("x-request-id")
```

Code that was written for OpenAI and already reads `x-request-id` can keep that header name.